SCIM group mappings are an administrative control in Claude for Government; SCIM is a standard for exchanging user and group identity information between systems. According to Anthropic's July 7, 2026 announcement, administrators can use these mappings to set three things for specific seat tiers: rate limits, dollar caps and allowed models.